**Pagination on `GET /v1/sessions`**

`GET /v1/sessions` lists sessions in Claude Managed Agents (beta) and returns them in pages. The `limit` query parameter controls the page size. Responses carry two cursors, `next_page` and `prev_page`, and either one is sent back in the `page` parameter of the following request: `next_page` moves forward and `prev_page` moves back. A `null` in `next_page` means that no more results remain. A `null` in `prev_page` marks the first page.